Fatima's bot now enters her choir's online rehearsals and appears in the attendee list, but it captures nothing. She teaches music, codes on weekends, and wants to know which steps come after getting in.

The Zoom plugin's Meeting SDK Bot (Linux) guide gives the order. Once joined, the bot calls `CanStartRawRecording()` first and then `IMeetingRecordingController::StartRawRecording()`. After that it subscribes to the raw audio and video. The guide's flow for the bot reads:

```text
Meeting SDK Linux bot
  -> join with retry
  -> CanStartRawRecording()
  -> StartRawRecording()
  -> subscribe raw audio/video
  -> write PCM/YUV or forward to AI pipeline
```

The last line is a choice. PCM is the format of the raw audio data and YUV that of the raw video, and the bot either writes that data itself or forwards it to an AI pipeline. Fatima wants rehearsal files, so her bot writes the data.